# Design note: tokens and Anthropic API traffic on a self-hosted Agent Proxy

A self-hosted Agent Proxy, in public beta, runs in your network and carries outbound traffic for Claude Tag sessions in a self-hosted environment. Runners are what those sessions run on.

## Where tokens live

By default, runners behind the proxy and their sessions hold tokens that work only through a self-hosted Agent Proxy for their environment. The runner and session tokens that the Anthropic API accepts directly are kept in the proxy's memory. The restriction isn't total: some tokens on the runner work without the proxy as well, such as the secret the runner starts with. That starting secret is either the environment secret or an on-demand runner's single-use secret. The proxy sees it and sends it to Anthropic to be checked.

## What the proxy decrypts

Connections to the Anthropic API are decrypted by default. They carry model calls, claude.ai connector calls, and the session's transcript.

## Calls the proxy makes for itself

The proxy calls the Anthropic API for four purposes:

* getting short-lived tokens with its Agent Proxy key
* getting Anthropic API tokens for runners and sessions
* sending a heartbeat about every 30 seconds, with details such as a random ID and its version
* fetching the certificate authority (CA) certificate for the GitHub relay

The running proxy sends no telemetry and calls no other Anthropic address on its own behalf.

## Installation and diagnostics

These sit apart from the running proxy's calls. On a VM and in Kubernetes, the proxy's own Claude Code downloads the proxy binary from the Anthropic API. On a VM, that Claude Code is installed and updated from `claude.ai` and `downloads.claude.ai`. The proxy's `doctor` command also tests whether `downloads.claude.ai` is reachable.